**Copying to the clipboard from a portable slash command**

Copying a file to the clipboard in a Claude Code slash command meant for a marketplace should not depend on one system's tool. A portable approach tests for tools in turn with `command -v` and uses the first one found:

```bash
pbcopy < file.txt                        # when pbcopy exists
xclip -selection clipboard < file.txt    # otherwise, when xclip exists
cat file.txt | clip.exe                  # otherwise, when clip.exe exists
```

When none is present, the command echoes "Clipboard not available on this platform". The command-development skill's `marketplace-considerations.md`, in anthropics/claude-plugins-official, presents this as the good pattern and calls a bare !`pbcopy < file.txt` bad, since it is macOS-specific.